`matter-brief` is a skill in the Referent plugin for law firms, listed in the Claude marketplace. It gets a user up to speed on a matter, a piece of client work held in Referent. The skill covers status, chronology, upcoming deadlines, recent documents and correspondence, open tasks, and financial position. Its description says to use it when the user asks what is happening on a matter.